**How to configure a Visual Studio project for the Zoom Meeting SDK**

These steps follow the project properties template in the Meeting SDK Windows reference of the partner-built Zoom plugin, found in Anthropic's knowledge-work-plugins repository.

1. Create a new C++ Console Application.

2. Under C/C++ → General → Additional Include Directories, add the SDK header folder, two of its subfolders and the vcpkg include folders for jsoncpp and curl:

```
$(SolutionDir)SDK\$(PlatformTarget)\h
$(SolutionDir)SDK\$(PlatformTarget)\h\meeting_service_components
$(SolutionDir)SDK\$(PlatformTarget)\h\rawdata
C:\vcpkg\packages\jsoncpp_$(PlatformTarget)-windows\include
C:\vcpkg\packages\curl_$(PlatformTarget)-windows\include
```

3. Under Preprocessor → Preprocessor Definitions, enter `WIN32`, `_CONSOLE`, `_UNICODE`, `UNICODE` and `%(PreprocessorDefinitions)`. Add `_DEBUG` for the Debug configuration.

4. Under Code Generation → Runtime Library, pick Multi-threaded Debug DLL (/MDd) for Debug and Multi-threaded DLL (/MD) for Release.

5. Move to the Linker settings. General → Additional Library Directories takes three paths:

```
$(SolutionDir)SDK\$(PlatformTarget)\lib
C:\vcpkg\packages\jsoncpp_$(PlatformTarget)-windows\lib
C:\vcpkg\packages\curl_$(PlatformTarget)-windows\lib
```

6. In Input → Additional Dependencies, list `sdk.lib`, `ws2_32.lib` and `%(AdditionalDependencies)`.

7. Finish in Build Events with a Post-Build Event command line:

```cmd
xcopy /Y /D "$(SolutionDir)SDK\$(PlatformTarget)\bin\*.*" "$(OutDir)"
xcopy /Y /D "$(ProjectDir)config.json" "$(OutDir)"
```

The first command copies all SDK DLLs from the SDK's `bin` folder to the output directory. The second copies `config.json`, the app's configuration file, from the project directory to the same place.